Plugins that an organization distributes through a marketplace are shown to its Claude users in the same place as other available plugins. To see them, a user goes to Customize > Plugins and opens Discover. A plugin received directly from a colleague won't be in that tab, because those appear under "Shared with you" instead.